A publishing startup wants Claude to draft an entire handbook in one response, but 128,000 output tokens leaves too little room for the later chapters. The team has been stitching partial drafts together by hand.

Extended output, a beta feature of the Message Batches API (which processes Messages requests asynchronously), fits this job. Sending the `output-300k-2026-03-24` beta header lifts the `max_tokens` ceiling of a batch request from 128,000 to 300,000. The model must have a batches ceiling in the output limits table, as Claude Opus 5.5 does.

The parameter's spelling depends on the SDK language. Python uses `max_tokens`, Java and PHP use `maxTokens`, and C# and Go use `MaxTokens`. If the startup's backend is written in Go, it sends the header and sets `MaxTokens` to 300,000.